**I'm new to this. The plugin-dev toolkit for Claude Code has a pile of skills, so how does Claude know which one to read while it builds the parts of my plugin?**

The `/plugin-dev:create-plugin` command spells out the pairing. Phase 5, Component Implementation, instructs Claude to load the matching plugin-dev skill before implementing each component type. Skills call for skill-development, agents for agent-development, and hooks for hook-development. MCP (Model Context Protocol) integration uses mcp-integration, while settings use plugin-settings. One pairing is conditional: command-development covers the legacy `commands/` format, and Claude loads it only if you explicitly request that format.